Claude Fable 5.2 is priced at $8 input and $40 output per million tokens, double the $4 and $20 of Claude Opus 5.6. Its effort parameter defaults to `high` on the Claude API, where Opus 5.6 defaults to `medium`. Its reliable knowledge cutoff, June 2026, is earlier than the October 2026 cutoff of Opus 5.6. Both models are rated Moderate for latency and have always-on adaptive thinking, a 1M-token context window and 128K max output.